**The side effect of adding `owner/*` to a Claude Tag Bundle**

Adding an `owner/*` entry to a Claude Tag Bundle's repositories can take access away. If Claude's GitHub App no longer reaches a repository in that GitHub organization, the Bundle's access to that repository is removed. In every other case, access that a read of the Bundle's repositories does not return survives an update untouched. This behavior belongs to Update Bundle Repositories in the beta organization API:

```
POST /v1/organizations/claude_tag/bundles/{bundle_id}/repositories
```